`AnthropicAWS()` called with an empty argument list takes its AWS region and Claude workspace ID from the environment variables `AWS_REGION` and `ANTHROPIC_AWS_WORKSPACE_ID`. Neither value has a default, so both must be set. This Python SDK client then sends requests to Claude Platform on AWS:

```python
from anthropic import AnthropicAWS

client = AnthropicAWS()
client.messages.create(
    model="claude-opus-5-6",
    max_tokens=1024,
    messages=[{"role": "user", "content": "Hello"}],
)
```